The primary thread's open scripts can be listed by the agent itself in a Claude Managed Agents session with async tools (beta, header `managed-agents-2026-04-01`). From that list, the agent can end one script, and the server then closes the open calls of that script. A client triggers this by sending a `user.message` that asks the agent to end the work. The agent might not follow the request, so a client uses `user.interrupt` when the script must end.